After inheriting a property-maintenance platform, a developer finds four older Claude models named in its configuration files. She needs to know where each one is still offered before planning any migration.

Claude Opus 4.1, Claude Opus 4, Claude Sonnet 4 and Claude Sonnet 4.5 are all retired, each with exceptions on particular cloud platforms:

- Claude Opus 4.1 is retired except on Claude Models on Google Cloud (Google managed) and Bedrock.
- Claude Opus 4 and Claude Sonnet 4 are retired except on Claude Models on Google Cloud (Google managed).
- Claude Sonnet 4.5 is retired except on Amazon Bedrock (bedrock-runtime).

She can match each service's model against the platform it uses. A work-order service on Claude Sonnet 4.5 through Amazon Bedrock (bedrock-runtime) falls within an exception, while one using Claude Opus 4 on Bedrock does not. The Model deprecations page has further detail on retired models.